An analyst at an organization under HIPAA switched off a tool for herself. On her laptop her plugin can still call it, but when Claude Desktop starts Claude Code through an SSH host's own launcher, the same call is refused.

Claude Code's `hipaa-default` mod refuses plugin calls where `ceiling` is `deny`. That value is set on an MCP tool that is blocked for the organization or the member's role, that a host marks `always_deny`, or that a deny rule in managed settings names. A rule or switch of the person's or a repository's is normally not a block.

The SSH launcher start is an exception, as is any start whose `--managed-settings` cannot be read. There, a deny sent as `--settings` or `--disallowedTools` is a block and counts as managed, so a tool she switched off counts as blocked.